The same twelve lines appear around every Claude API call in a tabletop role-playing companion app written in TypeScript: check whether the request was refused, try a backup path, set a global flag to remember that it happened. The developer has copied the block nine times, and the copies are drifting apart.

Anthropic's SDK examples cover this ground under the name refusal fallback. On the client side, meaning in the application's own code, they demonstrate two things that match the home-made version: how to register middleware, and how to work with fallback state. For this app, the programs to read and run are under `examples/` in:

```
https://github.com/anthropics/anthropic-sdk-typescript
```

The developer should take the registration and state syntax from there unchanged. Equivalent examples exist for Python, Java, Go, Ruby, C# and PHP. The Rust SDK repository does not include them.